The program requirements in Enterprise Frontier Safeguards (beta) determine how much coverage a team needs for Safety Cases. A company that confirmed them when it accepted the terms responds to Anthropic's alerts within 48 hours and reports back within 7 days. If that company applied in the Verification Portal, its security contact also has to be reachable 24/7 for these alerts. A company that didn't confirm them isn't asked for 24/7 coverage and can send alerts to a queue that someone checks every working day.